Sixty thousand tokens went back into the prompt cache when one tool was added in the middle of a session, and 39,000 did so when the effort level moved from low to the default. Both counts come from Anthropic's August 24, 2026 triage-agent runs on Claude Sonnet 5 using the 5-minute cache. That arm averaged $0.95 USD per session, of which $0.23 USD paid for writing previously cached context a second time, the cost known as a cache re-write.